**Prompt-based hooks in Claude Code**

A prompt-based hook is a Claude Code hook declared with `type: "prompt"`. Hooks are handlers that Claude Code runs automatically at specific points in a session, and this kind does not execute a Bash command. When its event fires, Claude Code sends the hook input together with your prompt to a Claude model. The model replies with structured JSON that holds a decision, and Claude Code then processes that decision automatically. Not every hook event supports this type.